On Monday, a developer at a truck fleet maintenance company gave one mechanic's ongoing conversation a connection to the parts catalog, and it worked. On Tuesday, every new conversation was missing that connection.

This is how Claude Managed Agents is designed. The Monday change went through `sessions.update()`, which can alter `tools` or `mcp_servers` on an existing session while it is `idle`. That change is a session-local override: it creates no new agent version and does not propagate back to the agent, the persisted object that sessions reference by ID. New sessions inherit from the agent, which never received the catalog's MCP server.

The scope is useful for a one-off grant, since no other mechanic's session is touched. When every future session should have the connection, the change belongs on the agent object, which is updated with `POST /v1/agents/{id}`.